**Disabling the Edit button on the wrong rows**

A developer at a museum copies the **Read-only** labels from claude.ai into her admin tool and uses them to grey out the Edit button. Colleagues then find the button disabled on rules that can be edited, and enabled on rules where saving fails.

The label answers a different question. In claude.ai, **Read-only** describes the methods that a Claude Tag domain entry, a Bundle's allow or block rule, allows. Whether the Claude Tag API (beta, Claude Enterprise organizations only) can change an entry depends on the entry's `read_only` field. When that Boolean is `true`, an update or delete returns `400` with `domain_read_only`.

Her tool should fetch entries with `GET /domains` and tie the button to `read_only`. Claude Tag read-only mode is a third, separate thing and is unrelated to the field.